**A telescope tool whose photos never reach the model**

An astronomy club's assistant uses the Claude API's MCP connector, which links Claude to tools on an MCP server. One tool returns a photo from the club's telescope. To get the photo discussed, the developer has members download it and attach it to a new message.

A beta launched on December 18, 2026 removes that detour. Images from MCP tools are enabled on the MCP connector by sending this beta header:

```text
mcp-client-2026-11-21
```

With the header, Claude receives the images that a tool returns. The response also includes them in the `mcp_tool_result` block, so the app can read the telescope photo from that block and show it beside Claude's answer.